Pro, Max, and Ultra plans, along with eligible organizations on Team and Enterprise plans, were named by Anthropic as the recipients of a rollout arriving through the Microsoft 365 connector. The eligibility condition was attached to organizations on Team and Enterprise. What was rolling out was Claude's ability, in apps that can save files, to ask for a complete Microsoft 365 file and not just its text. Anthropic's changelog titled the feature "Request full Microsoft 365 files."